**Four misconceptions about improving a Claude support ticket classifier**

Teams that route tickets by intent through the Claude API, for instance with `claude-haiku-5-5`, may hold some of these beliefs.

**"Once the test script reports accuracy and cost, the evaluation is complete."** A script that returns the values for accuracy and cost per classification supplies only the inputs. Clear thresholds and benchmarks are still required, because they define what a good result is.

**"The prompt can always take more examples."** Examples, meaning sample tickets paired with correct intents, are the most effective means of improving performance, but one prompt strains in two cases. More classes demand more examples, which can leave the prompt unwieldy. Highly variable requests make it difficult to include enough of them.

**"A hierarchy of classifiers is a free upgrade."** A hierarchical design, where one classifier picks a broad category and another refines it, has a real advantage: separate prompts for each parent path permit targeted, context-specific decisions, and these can bring better accuracy and more nuanced handling. The drawback is time, since several classifiers can raise latency. For that reason, Anthropic's recommendation is to build such a system with Haiku, the fastest model.

**"Misrouted tickets are unpredictable, so the prompt can't address them."** Several scenarios in which Claude might misclassify are known ahead of time: requests made implicitly, emotion that overshadows intent, and tickets that raise multiple issues. For each, consider writing explicit instructions or examples into the prompt that show the desired handling. The list is not exhaustive, and a given deployment might have further cases of its own.